Helpers in the Zoom Video SDK for Linux (C++) are objects obtained from the main SDK object, and they control your own streams. The audio helper from `getAudioHelper()` offers `startAudio()` and `muteAudio(true)`. The video helper from `getVideoHelper()` offers `startVideo()` and `stopVideo()`. The share helper from `getShareHelper()` offers `startShare()` and `stopShare()`. In this example from the partner-built Zoom plugin, `video_sdk_obj` is the SDK singleton:

```cpp
IZoomVideoSDKAudioHelper* audio = video_sdk_obj->getAudioHelper();
audio->startAudio();
audio->muteAudio(true);

IZoomVideoSDKVideoHelper* video = video_sdk_obj->getVideoHelper();
video->startVideo();
video->stopVideo();

IZoomVideoSDKShareHelper* share = video_sdk_obj->getShareHelper();
share->startShare();
share->stopShare();
```